The `tres-wallets-upload` skill, in the TRES Finance plugin for Claude Code, defines the variables Claude sends for each on-chain wallet in the `updateBatchInternalAccounts` mutation. Every entry has a `name`, an `identifier` (the address), a `parentPlatform` (the network), `tags`, and `enforceCollectTransactions` set to `true`:

```json
{
  "name": "Treasury Hot",
  "identifier": "0xABCD...",
  "parentPlatform": "ETHEREUM",
  "tags": ["defi", "treasury"],
  "enforceCollectTransactions": true
}
```

The skill notes that `platformKeys` is not included for on-chain wallets.